"Server must exist" and "server must have one toolset" are two validation rules that the Claude Messages API enforces on requests using the beta MCP connector. Under the first, the `mcp_server_name` of an MCPToolset has to match a Model Context Protocol (MCP) server defined in `mcp_servers`. Under the second, each server defined there has to be referenced by exactly one MCPToolset. These request fields satisfy both:

```json
"mcp_servers": [
  {
    "type": "url",
    "url": "https://example-server.modelcontextprotocol.io/sse",
    "name": "example-mcp"
  }
],
"tools": [
  { "type": "mcp_toolset", "mcp_server_name": "example-mcp" }
]
```